Seven days is the look-ahead window for a briefing that the Common Room plugin for Claude can generate, and every external call in that period is covered. A user who runs it gets company context, profiles of the attendees, signal highlights, and recommended objectives. The plugin's Claude marketplace listing calls this feature Weekly Prep Brief.